**Eval runs are eating my budget. Can I skip some model and effort combinations without running them?**

Yes, by pruning on cost. Once a Claude API configuration passes your quality floor, it becomes the incumbent, and you only probe cells (a model tier at one effort level) projected to cost less. In the replay of a measured frontier-hard migration, this rule skips the mid tier's high-effort cell unrun, while the real program paid money to learn that the cell was priced above the incumbent. Project each cell's cost from the tier's token prices times a measured token profile matched to the candidate's effort, never from priors alone. A pruned cell is deferred rather than deleted, so re-admit it if the projections recalibrate.